A developer maintaining an employee onboarding chatbot is writing a request to unhook a workspace from the company's Amazon S3 bucket. Her draft changes only the storage setting, and the workspace currently has human review switched off.

On Claude Platform, with Enterprise Frontier Safeguards (EFS, in beta), Anthropic might refuse a detach that leaves Anthropic Human Review off. The Admin API lets her handle both settings in one update: `safeguards_storage` becomes type `internal`, and `inference_data_privacy.human_review` becomes type `enabled`, which turns Anthropic Human Review back on. In the Python SDK:

```python
client = anthropic.Anthropic()

workspace = client.beta.organization.workspaces.update(
    "wrkspc_01JwQvzr7rXLA5AGx3HKfFUJ",
    inference_data_privacy={
        "safeguards_storage": {"type": "internal"},
        "human_review": {"type": "enabled"},
    },
    betas=["efs-2026-10-01"],
)

privacy = workspace.inference_data_privacy
if privacy and privacy.safeguards_storage:
    print(f"safeguards_storage: {privacy.safeguards_storage.type}")
```

The final lines print the storage type that the response reports.